**Organization settings > Usage and Claude Approvals classifier runs**

**Organization settings > Usage**, at claude.ai/admin-settings/usage, is where you set a spend limit for classifier runs in Claude Approvals. That limit caps the month's spending, while the `budget` key in a classifier's `def.yml` caps a single run. Setting the spend limit takes an Owner role. Claude Approvals, which bills classifier runs that call a model to your organization's usage credits, is in public beta on Team and Enterprise plans.